Access to the cluster or the first Docker Compose host covers only part of moving a Claude Enterprise MCP tunnel to a certificate authority (CA) that setup added. Several actions happen on the tunnel's page in claude.ai: spotting the added CA under **Certificates**, matching it against the install's printed CA fingerprint, revoking the old CA, and revoking the setup tokens obtained for the install. All four call for someone with the Owner or Primary Owner role.